**Where does the extra thoroughness in a Claude orchestration mode come from, if not a special effort tier?**

*Surely something internal gets unlocked.*

Nothing gets unlocked. Claude has no hidden effort level above the values listed on the Effort documentation page, so Anthropic's orchestration mode example runs requests at a documented value, `xhigh`. The rest comes from prompting. Mid-conversation system messages remind the model that the mode is active, and the orchestration tool's description grants standing consent to run a multiagent workflow for each substantive task without asking first. Pick your effort setting from the published list and put your design work into the reminders and the tool description. The reminders require a model and platform that support mid-conversation system messages.